Calls to `toFile` are awaited and take three arguments: the data, a file name and an options object containing `type`. The helper is a named export of `@anthropic-ai/sdk`, the Anthropic TypeScript SDK, and its result is a valid file upload value. The data can be a `Buffer`, a `Uint8Array` or a Node read stream, and the stream example below leaves the name `undefined`.

```typescript
import fs from "node:fs";
import { toFile } from "@anthropic-ai/sdk";

const fromBuffer = await toFile(Buffer.from("my bytes"), "file", { type: "text/plain" });
const fromStream = await toFile(fs.createReadStream("/path/to/file"), undefined, {
  type: "application/json"
});
```